**Three models in our logs, two broke on February 19, 2026. Why not the third?**

*Reviewing old Claude API incidents. Sonnet 3.7 and Haiku 3.5 calls died that day, but Haiku 3, which is older, carried on.*

That date meant different things for those models. Claude Sonnet 3.7 (`claude-3-7-sonnet-20250219`) and Claude Haiku 3.5 (`claude-3-5-haiku-20241022`) were retired on the Claude API on February 19, 2026, so requests to them began to fail. They had been deprecated earlier, on October 28, 2025 and December 19, 2025 respectively. For Claude Haiku 3 (`claude-3-haiku-20240307`), February 19, 2026 was only the deprecation date: a deprecated model still functions, though it's no longer recommended. Its retirement followed on April 20, 2026, so your logs should show failures for it once that date arrived.